A recipe-planning app talks to Claude on Google Cloud and needs two beta features at once. The HTTP helper adds a fresh header line for each one, and only one of the features ever seems to be active.

The repeated header is the cause. Google Cloud reads only one `anthropic-beta` header and ignores the rest, so the other beta name is never picked up. To send several Claude betas by header, put all the names in a single header, separated by commas:

```
anthropic-beta: thinking-binding-controls-2026-08-01,mid-conversation-tool-changes-2026-07-01
```

The helper should collect the names first and write the header once. This single-header form is also the way to send several betas on the Claude API, Claude Platform on AWS, Microsoft Foundry and Amazon Bedrock `bedrock-mantle` endpoints, provided that the platform accepts each beta. Amazon Bedrock's InvokeModel API uses the body's `anthropic_beta` array instead.